**Q: Inherited a codebase that passes a JSON schema through `output_format` along with a beta header. Is this stale? We also deploy on Microsoft Foundry.**

For the Claude API, it reflects the beta-era style. Structured outputs, the feature that guarantees Claude's responses conform to a schema, left beta on the Claude API on January 29, 2026. With that release the beta header was no longer required, and the `output_format` parameter moved to `output_config.format`. Existing beta users were allowed to keep sending the beta header during the transition period.

Treat your Foundry deployment separately. As of that January 29, 2026 release, structured outputs remained in beta on Microsoft Foundry, and on Amazon Bedrock as well.